To set out what a trial could cost participants, what it could offer them, and how the two compare, a draft protocol from Anthropic's clinical-trial-protocol skill (anthropics/healthcare repository) uses three subsections in sequence. Known Potential Risks comes first as A, Known Potential Benefits follows as B, and Assessment of Potential Risks and Benefits closes as C. Together they form protocol Section 2.3, Risk/Benefit Assessment, which Claude is told to write in Step 2, "Clinical Protocol Foundation", defined in the file `02-protocol-foundation.md`.